While preparing a classroom demo on AI-assisted product work, a bootcamp instructor checks that each step of a sample workflow points at the right folder. One path doesn't match the directory he sees listed.

He is looking at the phase 2 `PROMPT.MD` of "How We Claude Code", a workshop sample in Anthropic's cwc-workshops repository. That prompt has the AI read the phase 1 spec file first and then help the user work out the app's overall design. Its first sentence reads:

```
Read ../phase-1-planning for its spec file, then help me figure out the overall design of this app.
```

The prompt gives the spec's location as `../phase-1-planning`, but the workshop README names the phase 1 folder `phase-1-exploration`. The instructor can point this difference out to his students and confirm where their spec file sits before they run the phase 2 prompt.